An overnight job tags thousands of museum catalog entries, calling `client.messages.parse()` in the Python SDK for each one. The loop has no error handling around that call. One morning after the move to Claude Opus 5.6, the developer finds that a JSON error stopped the run partway through.

With structured outputs, the Claude API feature that shapes a reply to a JSON schema, `client.messages.parse()` can raise a JSON error on Claude Opus 5.6. This holds in both the Python and TypeScript SDKs. Code migrating from Claude Opus 5.5, earlier Opus models, Claude Sonnet 5.5, or Claude Sonnet 5 should move to the latest SDK version and catch parse errors.

For the catalog job, that means wrapping each `parse()` call in a `try`/`except` block, or `try`/`catch` in TypeScript. The handler can record the failed entry and let the loop continue with the next one.